A $0 extra-usage spend limit on a Claude Enterprise plan turns extra usage off entirely for that user. In the "Blocked by a spend limit" section of Organization settings > Usage, the user can appear in the "Blocked right now" count. Their time, however, isn't counted as time lost to a spend limit. The member-days figure and the chart include only members whose limit is above $0 and who reached that limit.